A monthly bulletin at a regional newspaper group on Claude Enterprise shows staff engagement with Claude. The editor-in-chief now wants token spending added, plus a button that invites new reporters. The developer wonders whether the existing key stretches that far.

It covers two of the three jobs. The key is an Analytics API key, meaning an Enterprise Admin API key created in claude.ai with the `read:analytics` scope. That scope works with the Claude Enterprise Analytics API, which provides the engagement and adoption figures, and also with the Usage and Cost Analytics API, which provides token usage and cost data. The spending section needs no new credential.

The invite button is different. Endpoints for members and invites are Admin API endpoints, and an Enterprise Admin API key needs scopes other than `read:analytics` to call them.